**Can an MCP client resume an SSE stream?**

A developer writing a Model Context Protocol (MCP) client or server might plan to pick up a Server-Sent Events (SSE) stream where it left off by using the ID of the last event. For Streamable HTTP in revision 2026-07-28, that plan has no backing in the protocol. The feature that is explicitly unsupported is resumable SSE streams via `Last-Event-ID`.